Mid-conversation system blocks and the `usage.output_tokens_details` field entered the API coverage of Anthropic's command-line tool on 2026-05-28, together with a new model, `claude-opus-4-8`. The three additions were announced as one feature entry in the anthropics/anthropic-cli project. They shipped in `ant` CLI 1.10.0, the last release of May 2026.